# Worked Example: Checking a Draft Revenue Paragraph

Suppose a draft earnings update says only, "Revenue beat on strong performance." The quality checklist of the earnings-analysis skill in Anthropic's `anthropics/financial-services` repository would catch several gaps. The figures below come from the sample beat paragraph in the skill's workflow.

**Content.** The beat or miss must be clearly stated and quantified, and key drivers explained, not reduced to "strong performance". The sample does both: revenue of $13.5B exceeded the internal estimate of $13.1B by $400M (3%) and consensus of $13.2B by $300M (2%), driven primarily by Direct-to-Consumer channels growing 18% year over year. Across the report, the content checks also call for old versus new estimates, a price target updated or explicitly maintained, a rating confirmed or changed with rationale, guidance analyzed if provided, and thesis impact assessed.

**Accuracy.** The $13.5B must match the company's reported result exactly, and the estimate and valuation math must check out. Ticker, company name and numbers are checked for typos, charts must match their text descriptions, and the date must be current.

**Citations (mandatory).** The $13.2B consensus needs its source and date. A key statistic such as the 18% needs a footnote with a page or slide reference. Figures cite a specific document and date, tables carry a document reference, guidance changes cite both current and prior guidance, and earnings call quotes give speaker and approximate timestamp.

**Timeliness.** That consensus must be a pre-earnings estimate, not a post-earnings one. All data must come from the latest quarter, and the report is published within 24-48 hours of the earnings release.